If a script that creates or archives Claude Platform workspaces can't authenticate, check the scope of its key. A credential tied to one workspace, such as a workspace key, can't be used for this job. Switch to an organization-scoped personal or service account key (it can do only what its owner is permitted to do), an `org:admin` access token, or a Console Admin API key. Those are the credentials that the workspace endpoints of the Admin API take.